Imagine a project channel in Slack that is about to be shared with a second workspace. The tools that Claude can use in it may not stay the same, because sharing alters which sets of access are in effect for the channel. Those sets are Claude Tag Bundles, attached to channels or workspaces so that Claude can work with a team's tools. Claude Enterprise organizations using the beta Claude Tag API need to treat cross-workspace sharing as a factor in Bundle planning.